No settings have to be edited or saved in the Claude Console when the material inside a workspace's encryption key changes and the key itself stays the same. That operation is key material rotation, and Claude Platform supports it for a customer-managed key (CMEK), which lives in your own key management service. The workspace simply continues with the CMEK it already has. Switching to another key is a separate job that requires a new workspace.